Reproducibility, easier calibration and diagnostic value are the three gains from splitting an eval score by property. Where a Claude API application's output has several independent qualities, each becomes its own metric, for instance `{correct, formatted, concise}`. If a model does the grading, one judge call for each property is preferred. This approach is summed up as atomic checks over holistic scores.